Patients are left waiting while reviewers spend hours cross-referencing material, and Anthropic presents Claude as a help with that delay. By Anthropic's account, Claude prepares draft requests for someone to review, points out where documentation is missing, and notices who has been overlooked. The workflow in question is prior authorization, which Anthropic features among the uses of Claude on its healthcare page at claude.com/solutions/healthcare.